**Can I paste one identical `environment:` block into both `setup` and `tunnel-client` to add our forward proxy? Claude Enterprise MCP tunnel, reference Compose file.**

The two services start from different places. `tunnel-client` already has an `environment` key that holds `TUNNEL_ID`, so add the `HTTPS_PROXY` line to that key:

```yaml
  tunnel-client:
    environment:
      TUNNEL_ID: ${TUNNEL_ID:?}
      HTTPS_PROXY: http://proxy.example.corp:3128
```

`setup` has no `environment` key, so create one:

```yaml
  setup:
    environment:
      HTTPS_PROXY: http://proxy.example.corp:3128
```

Skip the second edit if you deleted `setup` to use your own server certificate. Both edits apply only to networks that have a forward proxy; without one, leave the services as they are.